The `init` command of the `@thinhledev/harness` package is the setup step for Harness Loop by Thinh Le, a Claude marketplace plugin that gives AI coding agents a five-stage process. It is run inside a project:

```
npx @thinhledev/harness init
```

According to the plugin's listing, the command records the project's facts and guardrails. The same run also sets the project up for Codex.